**We're on Claude Platform on AWS. How do we update a session resource's token?**

*Same api.anthropic.com URL with a bearer key, I assume?*

No, both the host and the authentication differ. On Claude Platform on AWS, the Managed Agents beta endpoint Update Session Resource uses a regional host, and curl signs the request with `--aws-sigv4` and your AWS credentials:

```bash
curl https://aws-external-anthropic.$AWS_REGION.api.aws/v1/sessions/$SESSION_ID/resources/$RESOURCE_ID \
    -H 'Content-Type: application/json' \
    -H 'anthropic-version: 2026-10-21' \
    -H 'anthropic-beta: managed-agents-2026-04-01' \
    --aws-sigv4 "aws:amz:$AWS_REGION:aws-external-anthropic" \
    --user "$AWS_ACCESS_KEY_ID:$AWS_SECRET_ACCESS_KEY" \
    -H "x-amz-security-token: $AWS_SESSION_TOKEN" \
    -H "anthropic-workspace-id: $ANTHROPIC_AWS_WORKSPACE_ID" \
    -d '{
          "authorization_token": "ghp_exampletoken"
        }'
```

The region appears in both the hostname and the signing string. This example also passes the AWS session token in `x-amz-security-token` and the workspace in the `anthropic-workspace-id` header. The body matches the Claude API version, and currently only `github_repository` resources support token rotation.